A report generator produces long documents over many turns, and its team has just enabled a second beta so that interrupted output can be picked up. The existing recovery code was written before that change, and an engineer asks whether it still applies.

It needs review. The generator uses message threads on the Claude API (beta, header `message-threads-2026-08-12`), which keep a conversation on the server. The standard step for a `pause_turn` stop on a thread is a continue request from that response's `id` with `"messages": []`.

Once a request enables Resumable Messages, also in beta, other steps apply after three kinds of stop: `max_tokens`, `server_timeout` and `pause_turn`. For those stops, the team should follow the Resumable Messages guidance on working with message threads instead of assuming that the standard thread handling carries over.